Standing mode, the scheduled CRM sweep in the crm-autopilot skill of Anthropic's small-business plugin, tells Claude to record the timestamp of each run. Every run pulls the activity that has happened since the previous one, so the saved timestamp is how the next sweep knows where to start. The skill's reason is that logging the same meeting twice is a visible error and clutters the record the owner relies on.